**Missing wait tool entry**

A 3D printing service has Claude submit slicing jobs. The developer's code answers each call with `status: "running"` and plans to send the finished estimate later. The Claude Messages API responds with a 400 `invalid_request_error` whose message includes:

```text
a request with a running or late result needs an entry for the wait tool
```

The service is using async tools without declaring a required piece. This error occurs when `messages` contain a running result or a late result (one that follows an earlier result of the same call) and `tools` has no entry for the wait tool.

The fix is to add the wait tool to `tools`. A custom tool named `wait` doesn't count, and it must be renamed first, along with its earlier calls in `messages`. On a message thread, a continue request can't send `tools`, so the conversation is replayed in a new create request that declares the wait tool.